A time-sensitive message can land in a busy work channel without the person it concerns ever being tagged. Catching messages of that kind is one job Anthropic gives to Claude Duet, its standalone proactive agent for work. According to Anthropic's December 10, 2026 post, the agent keeps up with the connected chats and channels a user is in and calls out what is time-sensitive, whether or not the user was tagged.